**Q: I'm moving from the Claude Messages API to Managed Agents. Where do I put `cache_control` so that caching turns on?**

You don't need to turn it on. Prompt caching, which reuses an already processed prompt prefix, works differently in the two products. In Managed Agents it is always on: cache entries use a 5-minute lifetime by default, and you can see cache reads and writes in the session's usage.

The opt-in step you remember belongs to the Messages API. There you request caching with `cache_control`, placed either at the top level of the request or on individual blocks.